Cracked housings came off a moulding line on Tuesday night, but the process engineer's sensor file stops on Monday. The remaining evidence also points equally at two explanations, and his manager wants one answer.

Both problems are covered in `root-cause-capa`, the root-cause investigation skill of Anthropic's Claude for Manufacturing plugin. When the sensor export does not cover the event window, the skill tells Claude to say so: "Do not reason from adjacent data as if it were the event." Monday's readings cannot stand in for Tuesday night.

When evidence supports two root-cause candidates equally, Claude is told to present both and not to break the tie artificially. This follows the skill's rule to rank rather than conclude: a confident wrong root cause closes the investigation, and the fix fails. The ranked list is followed by the cheapest test that would discriminate between candidates.